Anthropic's customer story on GitLab, the DevSecOps company, lists three results of GitLab's use of Claude. Several Claude-powered features were implemented across the GitLab platform. Claude delivered high-context and accurate code generation for users; the models GitLab chose for its AI-powered Duo features were Claude 3 models. Claude also accelerated the development and deployment of AI features for GitLab's engineering team.